Object fields in a Claude structured outputs schema need their keys listed. If a field comes back as an empty object on a supported model such as `claude-opus-5-6`, name the keys in the schema. When the keys aren't known ahead of time, use an array for that field instead. This Python schema spells out the keys of an `address` object:

```python
schema = {
    "type": "object",
    "properties": {
        "address": {
            "type": "object",
            "properties": {
                "street": {"type": "string"},
                "city": {"type": "string"},
            },
            "required": ["street", "city"],
            "additionalProperties": False,
        }
    },
    "required": ["address"],
    "additionalProperties": False,
}
```